Step 2 of the `onboarding` skill in the Claude for Manufacturing plugin is bulk document intake, where the plant hands over its own documents during setup. It runs once Step 1, the systems interview and connector test, has established which connectors are live. The skill tells Claude to name the exact documents in groups and to tag every line that a live connector covers, as in `(skip — NetSuite is connected)`. A plant can skip the step, or re-run it later by saying "here's more". The document list, the routing table and the way each kind of file is mined are in `reference/document-intake.md`.